A support engineer at a marine-navigation software firm is scripting a help request to Anthropic about some flagged messages, and she plans to zip up the full conversation and attach it. Her firm runs Enterprise Frontier Safeguards (beta), where such a report is called a Safety Case and the record of a flagged message is its Transcript.

The attachment step can go. Her request goes to the Anthropic account team and should quote the Safety Case's ID, which is how Anthropic finds the right case. Quoting or supplying a Transcript is not needed.

She also shouldn't write as though the recipient has read the conversation. Enterprise Frontier Safeguards requires Anthropic Human Review to be off, so the people at Anthropic who handle the case can't read her Transcripts. They see limited details, such as the ID, the category, and any proposed action.